**Self-hosted sandbox: security work that becomes yours**

A self-hosted sandbox puts the isolated workspace of a Claude Managed Agents (beta) agent on your infrastructure and makes you the operator of the worker hosts. A worker is the program you run to execute the agent's bash and file tool calls. Security tasks come with the operator role. You harden the sandbox image, you control network egress, and you isolate sessions from each other. In a cloud environment, by comparison, you operate nothing.